In the date check of the `quote-build` skill, part of Anthropic's Claude for Manufacturing plugin, "work content" means the setup plus run hours that a job adds, broken out by work centre. The hours come from each operation's winning rung on the hours ladder described in `hours-ladder.md`, and the basis has to be named. The skill's example reads: "Cell B: 31.4 h, rung 2, closed-job actuals". A load check built on first-principles hours must say so.